Tomás, who maintains internal documentation tooling, blocked a whole section of a website for a sandboxed script and then tried to reopen one folder by adding it to the permitted list. The folder stayed blocked. He had borrowed a habit from the filesystem settings of Anthropic's Sandbox Runtime (srt), where `allowRead` re-allows paths inside `denyRead`.

Network request rules in srt rank differently: a deny beats an ask, and an ask beats an allow. A network `allowRead` therefore doesn't reopen `denyRead`. Exceptions belong in the entry's `unless` field, as in this `denyWrite` entry, which blocks git pushes except to one organisation:

```json
{
  "path": "git.example.com/**/git-receive-pack",
  "unless": ["git.example.com/my-org"],
  "reason": "Push to my-org only"
}
```

Tomás has to move his folder out of `allowRead` and into `unless` on the deny entry.